**Briefing: Suspect Parts That Have Left the Plant**

*Subject: customer-side containment in the `ncr-writeup` skill of Anthropic's Claude for Manufacturing plugin*

**Timing.** The skill, which writes nonconformance reports, treats containment as work done before the root cause is known. Its reference says the point is "to stop the bleeding, not to explain it," and that a plan waiting on a diagnosis does not count as containment. All three customer-side locations usually carry immediate urgency.

**The three locations.**

- `installed_at_customer` is not visible in the plant's records at all. The typical action is to ask the customer whether any parts have been installed or shipped on.
- `at_customer` is drawn from delivered shipment records in the ERP (the enterprise resource planning system), not from the `inventory` tab. The typical action is to notify the customer and request quarantine of the receipt.
- `in_transit` is drawn from ERP shipment records not yet delivered. The typical action is to intercept at the carrier while the shipment is still the plant's to stop.

**Main hazard.** The reference calls a location nobody has walked yet the most dangerous entry in a containment plan. An entry of `qty: 0, checked: true` means someone looked and found none, whereas `qty: 0, checked: false` means no one has looked and the location is neither clear nor contained. `installed_at_customer` very often falls in the second group, since the plant's records cannot answer the question. The skill writes it as unchecked instead of dropping it.

**More than one customer.** Each customer gets separate containment entries and a separate notification, and these are never merged. The contractual clocks differ, the contacts differ, and one customer must not appear in another's notification.